The sole in-house lawyer at a medical device distributor is setting up Claude for her business teams. Colleagues often finish checking an NDA and then don't know where to send the result, and she wonders when she gets to specify that.

It happens during the cold-start interview, the conversational first-run setup in which the commercial-legal plugin of Anthropic's claude-for-legal repository learns how a team works. According to the plugin's nda-review skill, the interview asks: "When someone finishes an NDA triage, what do you want them to do with the output? I'll add that as a standing instruction at the end of every review." At triage time, the skill has Claude read `closing_action` under `## NDA triage preferences` in the plugin's CLAUDE.md and, if configured, append it verbatim to every output.